Claude for Word, the Microsoft Word add-in for Pro, Max, Team, and Enterprise plans, can review and revise contracts, draft memos, and edit prose. Anthropic's best practices ask you to verify that its outputs match your firm's playbook and standard positions. If you ask it to insert your standard fallback language into a clause, for example, compare the result with the position your firm actually takes. The add-in is not recommended as a replacement for legal or financial judgment.